**Omitted responses in an async tools conversation**

An omitted response is a reply from Claude that the application never appends to `messages`. Two typical cases are an empty response and one that `max_tokens` truncated partway through a tool call. This matters for async tools on the Claude Messages API, where a slow call is first answered with `status: "running"` and its outcome is sent later. After an omission, the history still ends with the application's latest `user` message. Any tool result that becomes ready goes into that message, subject to a limit of one result per call.